A developer on an internal tools team watches a colleague's signature appear on a PDF and wants to see the exact call that put it there.

In the PDF Viewer plugin from Anthropic's anthropics/knowledge-work-plugins repository, the `/pdf-viewer:sign` command places a signature by calling the `interact` tool with the `add_annotations` action. The signature is an annotation of type `image`, following this example:

```json
{"action": "add_annotations", "annotations": [
  {"id": "sig1", "type": "image", "page": 3,
   "imageUrl": "/path/to/signature.png",
   "x": 400, "y": 700, "width": 150}
]}
```

Here `page` selects page 3, `imageUrl` points to the signature file, `x` and `y` set the position, and `width` sets the size. The developer need not supply dimensions, because width and height are auto-detected from the image if omitted. The call adds a picture, which is not a certified or cryptographic digital signature.